A move away from automating simple tasks and toward complex workflows, with multiple steps that cross teams and business functions, was the overall pattern Anthropic saw in its survey data on AI agents. Anthropic reported this shift on December 9, 2025, in "How enterprises are building AI agents in 2026," its article on the 2026 State of AI Agents Report.